**I'm a designer, not an admin. Can I make our brand's design system in Claude myself, or does an owner have to do the whole thing?**

You can do most of it. Anyone who has access to design systems in Claude can create one, use it, and share it with specific people. Two steps are reserved for an owner of your organization: sharing the design system with the whole organization, and making it the default. One workable route is to build it, share it with a few teammates, and then ask an owner to handle those two steps. Design systems are in beta on Pro, Max, Ultra, Team and Enterprise plans, not Free. On Team and Enterprise, owners also control the Design systems template, which starts switched off on Enterprise.